Following a Claude Code update, analysts at a research firm report that a plugin's MCP server has vanished. The administrator, Jonas, changed nothing in the screening code he wrote months ago.

His code is a policy mod, a plugin running inside Claude Code that returns `{ refuse }` from its `plugin.register` hook when another mod is about to load. Before v2.1.326, that refusal left out only the hooks module. On v2.1.326 or later, the whole plugin stays out, including its MCP servers and the hooks in its `hooks/hooks.json`.

Jonas should add one line ahead of each refusal meant to stop only the mod:

```javascript
if (e.provides) return next({ ...e, provides: { ...e.provides, modules: [] } })
return { refuse: 'Acme policy: mods may not call ' + blocked.join(', ') }
```

Newer versions take the first line and load the plugin without its hooks module, while earlier versions fall through to `refuse`.